An authentication error from a service that reads its key from a JSON or form field can mean that a Claude Managed Agents session sent the vault placeholder unsubstituted. This happens with environment-variable credentials made in the Console, whose default covers headers only, whereas an API create that omits the location setting covers the body too. Enabling body injection fixes it, either with the tick option in the Console form or by a `POST` of the credential that sets `injection_location`:

```json
{ "injection_location": { "body": true } }
```